Forty seasonal workers start at a garden centre on Monday, and the office manager would rather not set up their phones one at a time. Her IT contractor, Bea, looks for a way to handle many people together in Zoom Phone.

The Zoom Phone API has a batch path for this, alongside a list call. The partner-built Zoom plugin for Claude records them in its Phone reference:

```
GET  /phone/users         listPhoneUsers
POST /phone/users/batch   batchAddUsers
PUT  /phone/users/batch   updateUsersPropertiesInBatch
```

Bea first lists the existing phone users with `GET /phone/users`. She then sends `POST` to `/phone/users/batch` to batch add users. When several workers' properties need changing later, `PUT` on that same path updates multiple users' properties in batch. The bulk update uses `PUT`, while an update to one user's profile at `/phone/users/{userId}` uses `PATCH`.